**Q: Do Cowork sessions turn up when listing local sessions with the Claude Compliance API? If so, how are they marked, and what do the times look like?**

They do. Anthropic's sample response for `GET /v1/compliance/apps/sessions/local` is itself a Cowork session, meaning Cowork in Claude Desktop on the user's machine. These are the relevant fields:

```json
{
  "product_surface": "cowork",
  "created_at": "2026-07-09T14:02:11Z",
  "updated_at": "2026-07-09T15:47:33Z"
}
```

The `product_surface` field names the product the session ran in, and `"cowork"` marks Cowork. Both timestamps are RFC 3339 in UTC. `created_at` is the session's first retained inference call and `updated_at` is its last. On the list endpoint, `updated_at` is a lower bound that can momentarily lag for a session that is still active.